An engineering manager notices that her team adds another restriction to its coding agent every week. She wonders whether other companies felt the same pull and what they decided.

Emergent, which builds autonomous coding agents with Claude, did. In Anthropic's case study, which names no Claude version, Emergent CEO and co-founder Mukund Jha said, "The bigger challenge was learning to trust it." By his account, the team kept wanting to constrain Claude, add guardrails and limit its capabilities. It then concluded that "Claude performs better with more freedom, not less." Emergent acted on that conclusion by giving Claude full access to virtual machines, which are computers simulated in software. The judgment is Jha's, drawn from Emergent's own platform, where agents run in cloud-based development environments.